**Bugs that depend on window size**

Some layout problems, such as a settings modal whose footer is clipped on narrow windows, appear only once the window is small enough. You can hand the search to Claude in Claude Code by describing the symptom and asking it to shrink the app window until the bug shows. Claude changes the window size, takes a screenshot of the faulty state, and then opens the stylesheets involved. The capability behind this is computer use, which in the CLI runs on macOS in an interactive session and is a public beta on Team and Enterprise plans.